**Folder trust for inline MCP servers**

Folder trust controls whether Claude Code loads an inline MCP server, one defined fully in an agent file's `mcpServers` field. For agent files in your project's `.claude/agents/` directory, or in the `.claude/agents/` of an `--add-dir` directory, the server loads only after you trust the folder the agent file came from. Two kinds of trust don't count: a parent folder's trust, and the automatic trust a `-p` or SDK session gets for hooks in settings files. Before v2.1.238, Claude Code loaded these servers without checking trust.